# Help desk conversation: Claude Desktop on an older Ubuntu machine

*Linux support for the Claude desktop app is in beta.*

**User:** I tried installing Claude Desktop on Ubuntu 20.04. Apt says `The following packages have unmet dependencies` and lists `libc6 (>= 2.34)`.

**Technician:** Your release is too old for the package, because Ubuntu 20.04 ships `libc6` 2.31. Move to Ubuntu 22.04 or later, or Debian 12 or later. Apt can also word this error as `Unsatisfied dependencies`.

**User:** I reinstalled with a minimal Ubuntu 22.04 image and added Anthropic's apt repository. Now `sudo apt install claude-desktop` gives `E: Unable to locate package claude-desktop`.

**Technician:** Apt hasn't found the repository. Did you run `sudo apt update` after adding it? `apt install` doesn't see a repository that was added after your last update.

```bash
sudo apt update
sudo apt install claude-desktop
```

**User:** That worked. But the app shows "Your sign-in won't be saved on this device", and I have to sign in at every launch.

**Technician:** Claude Desktop keeps your sign-in in the desktop's keyring, such as GNOME Keyring or KDE Wallet, and it couldn't reach an unlocked one. Are you on KDE Plasma?

**User:** No.

**Technician:** A minimal image that skips recommended packages leaves you with no keyring, as does installing with `--no-install-recommends`. On a desktop other than Plasma, install one:

```bash
sudo apt install gnome-keyring
```

If a keyring is present but locked, unlocking it is what's needed.

**User:** How do I know the fix held?

**Technician:** Restart the app and sign in. Quit, launch it once more, and check that you're still signed in.